# Design note: ordering overrides in a Claude Approvals rule

In `.claude/approvals.yml`, a Claude Approvals rule has a base `verdict` and can add an `override` list. Each entry needs an `if` condition and changes the verdict while that condition is true. Approvals goes through the list top to bottom and uses the first entry that is true.

An entry also needs one or more of `verdict`, `reuse`, and `findings`. Inside `verdict`, each field written replaces the rule's field, and `seats` is swapped as a whole. `reuse` and `findings` replace the rule's entire value. `purpose` and `use` are optional, and `use` can copy `verdict` and `findings`.

```yaml
  - purpose: "Two people, or one when Claude's review passes."
    paths: ["**"]
    verdict: { claude: comments, seats: 2 }
    override:
      - { if: "claude/code_review = error", verdict: { seats: 3 } }
      - { if: "claude/code_review = incomplete", verdict: { seats: 3 } }
      - { if: "claude/code_review = pass", verdict: { claude: approves, seats: 1 } }
```

**The strict verdict sits on the rule.** When a classifier such as `claude/code_review` ends its run with no answer, Approvals stops at the override that reads it and applies the rule's own verdict.

**The `error` and `incomplete` tests come first.** They catch a missing answer and go above the overrides that read the answer. An author can force either result, even after an answer such as `fail`, so these entries ask for more here.

**The classifier is read in an override.** In the rule's own `if`, a comparison with no answer fails the **Claude Approvals** check no matter who approves, unless another part of the condition settles it.

**Waiting is expected.** The check normally stays in progress during the run. It can finish early if approvals already meet every verdict the rule could still pick, unless the classifier's `tools` list `reviewers`. With a policy file in a subdirectory, such a classifier belongs only under `advisory`. After a rerun of one classifier, the earlier answer can count until the new one arrives.